Fitting pallets into delivery trucks is a puzzle, and a freight company's load planner, written with the Python SDK, lets Claude Opus 4.6 reason within a fixed allowance:

```python
client.messages.create(
    model="claude-opus-4-6",
    max_tokens=16000,
    thinking={"type": "enabled", "budget_tokens": 10000},
    messages=[{"role": "user", "content": "..."}],
)
```

The company wants Claude Opus 5.6, which answers thinking budgets with a 400 error. The migrated call changes the model ID, switches to adaptive thinking and adds an effort level, which controls how much the model thinks:

```python
client.messages.create(
    model="claude-opus-5-6",
    max_tokens=16000,
    thinking={"type": "adaptive"},
    output_config={"effort": "medium"},
    messages=[{"role": "user", "content": "..."}],
)
```

`medium` is where testing begins. Don't translate the 10000 in `budget_tokens` into a level. Run real loading problems at `medium`, then at `low`, `high`, `xhigh` and `max`, and choose from the results on those tasks.